Nobody answered a roofer's first email to a group of property managers, and his instinct is to send one line asking whether they saw it. The outreach-composer skill in Anthropic's Small Business plugin rules that kind of message out. It requires each message in a sequence, the planned series of emails to a prospect, to add something new.

The skill's reasoning is that a follow-up whose entire content is "just bumping this" trains people to ignore the sender. It tells Claude to give every touch, meaning each message to the prospect, a fresh reason to exist. It names four kinds: a different angle, a relevant result, a genuinely useful piece of information, or a clean close-out. The roofer's second email would carry something of that sort.